**I'm wiring up a cleanup script for external key configs on the Claude API. Is the `anthropic-version` header mandatory on the delete call, and what value should I put there?**

On the Delete External Key endpoint (`DELETE /v1/organizations/external_keys/{external_key_id}`, in the beta organization API), `anthropic-version` is an optional string header. Anthropic's example requests for this endpoint do include it, with the value `2026-10-21`, and that same value appears whether the call goes to the Claude API directly, to Claude Platform on AWS, or to Google Cloud (Anthropic managed). In curl it is written as:

```bash
-H 'anthropic-version: 2026-10-21'
```

Your script should also expect the call to be rejected for any config that a workspace still references.